**Deciding whether Claude fits a legal summarization project**

Claude, the large language model available through Claude Platform, can summarize legal documents so that key information surfaces quickly and legal research moves faster. Typical settings include contract review, litigation prep and regulatory work. Before writing any code, a team can check its needs against the indicators that point toward using an LLM such as Claude.

*Is the pile of documents large?* Manual review at scale consumes time and money. Claude processes and summarizes big sets of legal documents rapidly, which cuts both costs significantly. Due diligence, contract analysis and litigation discovery are the tasks where this speed is particularly valuable.

*Do you need metadata pulled out automatically?* Metadata here means facts about a document such as the parties involved, dates, contract terms or specific clauses. Claude can extract and categorize these items, which helps most with contract management, compliance checks and building searchable databases of legal information.

*Should every summary look alike?* Claude can write structured summaries in a format that you fix ahead of time. Standardized output is easier to read, simpler to compare across documents, and helps readers get through complex legal language or technical jargon.

*Is research the bottleneck?* Given large volumes of case law, statutes and legal commentary, Claude can identify relevant precedents, extract key legal principles and summarize complex arguments. Legal professionals then have more time for higher-level analysis and strategy development.

Each yes is an indicator in favor of Claude. A team that wants to see working code can open the summarization recipe in the Claude Cookbook, which shows an example legal summarization implementation at https://platform.claude.com/cookbook/capabilities-summarization-guide.